Daniel ships a linting CLI whose users run many different versions of Claude Code, some of them old. He wants his tool to recommend its official-marketplace plugin to as many of them as possible through the `<claude-code-hint />` tag, a stderr line that triggers an install prompt.

Checking the `CLAUDECODE` environment variable gives him the broadest coverage. All versions of Claude Code set `CLAUDECODE=1` in commands run through the Bash and PowerShell tools, and in hook commands.

That reach comes with a side effect. IDE extensions set `CLAUDECODE` in their integrated terminals too. A developer who opens one of those terminals and runs Daniel's linter personally will also cause the tag to be written, because a check on `CLAUDECODE` alone cannot tell that case apart from a command Claude Code started.